A session on a self-hosted Claude Managed Agents server that already has ten dynamic workflow runs open can't get an eleventh, because the server refuses to start it. Ten is both the default and the highest allowed number of open runs per session. Operators who want a tighter bound can go as low as one. This per-session count is governed by `workflows.max_open_runs`, which has the environment variable `CMA_WORKFLOWS__MAX_OPEN_RUNS`.